A developer at a video streaming startup has a bot that opens tickets for weak security settings. It treats any result containing the word "review" as a reminder to renew a sign-off, so real problems are filed as low priority.

The Claude Compliance API's security posture response (`GET /v1/compliance/organizations/{organization_id}/security_posture`) has two `status` values with the `rating` `failed`. The status `review` applies to an automatic control whose current value is looser than the recommended value. The status `failed` applies to automatic or manual controls, either because the current value does not meet the recommendation or because an attestation (a person's recorded sign-off) that the response leaves out produces that result.

The status `review` has no connection to `review_due`, which is a value of the attestation's `state` field meaning that its end date has come. The bot should match both values exactly, each in its own field.